# Questions and answers: July 2026 Claude Desktop changes that did less than their names suggest

Three changes to Claude Desktop's managed configuration in July 2026 are easy to misread. In each case the configuration surface changed while the behavior that users saw stayed put.

**The Chat tab became generally available. Did it switch on for everyone?**
No. In v1.21459.0 (2026-07-14) the keys `chatTabEnabled` and `chatAdvancedFileAnalysisEnabled` lost their Beta status, which made the Chat tab and advanced file analysis generally available. Availability and defaults did not change, and both features remained opt-in. An organization that had not turned them on still needed to do so.

**We set a plugin tool to `ask-session` on v1.21459.0. Why did users still get a prompt every time?**
The field `orgPluginSettings[].tools.permission` holds a tool's permission, and `ask` means a prompt on every use. Release v1.21459.0 added `ask-session` as an accepted value before the once-per-session approval flow was enabled, so in that release it behaved exactly as `ask`.

**`disableDefaultPlugins` was removed. Did default plugin marketplaces come back in third-party deployments?**
They did not. The key was removed in v1.18286.0 (2026-07-02) because it no longer had an effect. Third-party deployments always skip the default plugin marketplaces, and standard deployments always include them, so the type of deployment decides the result and the key has nothing left to control.

**What does each change mean for an existing profile?**
Keep explicit values for the two chat keys if users need those features. Treat `ask-session` as per-use prompting on v1.21459.0. Expect nothing from a leftover `disableDefaultPlugins` entry on v1.18286.0 or later.